**Q: How did Claude figure in Prosper Global's Sudan research?**

Prosper Global, a global humanitarian organization, used Claude on a market dataset analysis for its Sudan research. Nayid Orozco, who runs its Claude deployment, reported that the analysis was compressed from about a week into a day and a half. Orozco added that without Claude it would have taken a very different and less rigorous form, if it was possible at all. The work also produced a processing script, which Orozco said was in production at the time of Anthropic's interview. The script allows repeated analysis that, Orozco said, will build a larger understanding of market disruption and shifts.